**Rejecting a token request from Claude Managed Agents**

Sometimes the JWT that Anthropic posts for a Claude Managed Agents agent won't pass verification: it may have expired, its `jti` may already have been accepted, or the agent may not be allowed the requested scope. That JWT is a workload authorization grant, part of a beta offered on request. In any such failure, your authorization server responds with a standard OAuth error in place of an access token, for example `invalid_grant` or `invalid_scope`.